**My understanding is that the Claude for Manufacturing production report cares more about which way OEE is heading than about yesterday's figure alone. Is that right?**

Yes. The `daily-production-report` skill in Anthropic's Claude for Manufacturing plugin puts it as "Trend beats snapshot." Its example is a 68% OEE: if the figure was 61% last week, the meeting has a different conversation from the one it has if the figure was 74%.

OEE is not the only trend that the skill wants shown, though. It says that a week-over-week movers section showing only OEE "has missed the number the plant manager looks at first", so it also compares output against plan, downtime minutes and scrap dollars.